An observability engineer at a news publisher traces every Claude call that the newsroom's Java tools make. When Claude declines a request, editors ask what kind of refusal it was, so he added custom code that copies that detail from the response onto his traces.

The Anthropic Java SDK's client covers this itself. Version 3.22.0, released 2026-12-14, added the refusal category to the client's OpenTelemetry spans. A span is OpenTelemetry's record of one operation within a trace, and the refusal category names the kind of refusal.

He upgrades the tools to SDK 3.22.0 or later, confirms that the category shows up on the spans that the client produces for refused requests, and then removes his copying code. Tools still on a version before 3.22.0 predate this addition.